**`--debug` writes to stderr**

`--debug` is a global flag of `ant`, the command-line tool for the Claude API. It prints the full HTTP request and the full HTTP response, and it sends them to stderr. As a global flag it works across every endpoint. Redirecting stderr saves the exchange to a file for later reading:

```bash
ant models list --format jsonl --debug 2> http.log
```